**Which exporter writes Anthropic Java SDK spans to the console?**

A developer who wants every OpenTelemetry span from the Anthropic Java SDK printed to the console chooses that behavior while building the tracer provider. The expression has three layers: the provider on the outside, a span processor inside it, and the exporter at the center. For console output, the processor is `SimpleSpanProcessor` and the exporter is `LoggingSpanExporter`:

```java
var tracerProvider = SdkTracerProvider.builder().addSpanProcessor(SimpleSpanProcessor.create(LoggingSpanExporter.create())).build();
```

Calls that should be traced come after this provider has been registered.